To learn which version of Claude Code is bundled with the extension you run in VS Code, there is only one number to read. Extension v2.1.309, for example, carries Claude Code 2.1.309, because the two numbers are the same. The value to check is the version number of the Claude Code VS Code extension itself.